**A conversation at the whiteboard: "Where is the start-run call?"**

Two engineers are adding dynamic workflows to an agent on Claude Managed Agents (beta). A dynamic workflow run spreads a job with many pieces over many agents, each in its own thread.

*Priya:* I set `multiagent` to `{"type": "multiagent_20261001", "workflows": {"type": "enabled"}}`. Which method launches the run?

*Tom:* None does. The API has no call for that. You put the job in a `user.message`, and from there the agent writes the workflow itself and decides whether the job gets a run.

*Priya:* Then the setting is all I need?

*Tom:* The setting gives the agent the ability. You still add a line to the `system` prompt saying when to use it, every time you enable workflows. A user can also ask for a run in a `user.message`.

*Priya:* Easy. "Always use a workflow run."

*Tom:* Never write that. Each agent inside a run spends tokens, so a two-file question would pay for a fan-out it doesn't need. Keep runs for the tasks that call for them, and set a session budget.

*Priya:* What should the line contain?

*Tom:* Two things from your domain: the big tasks that warrant a run, such as scanning a whole repository or checking many sources, and the small ones the agent handles alone. A contract reviewer says it this way:

```text
You review contracts. When you're asked to review more than a few contracts, start a workflow run that reads them in parallel and combines the findings. Review one or two contracts yourself, without a run.
```

*Priya:* So for our code agent: start a run for a scan of the entire repository, and answer questions about a file or two directly.

*Tom:* Yes, and write both halves into the prompt.